# Getting a Private Document in Front of Claude

Suppose a developer building with the Claude API has an 800-page financial report, with sections such as Executive Summary and Risk Factors, and wants to ask, "What risk factors does this company have?" The report is private, so Claude has no idea what it says. The relevant information has to reach Claude through the prompt, and a prompt can hold only so much text.

Two approaches address this. The simpler one extracts every bit of text from the document and places it in the prompt beside the question:

```
Answer the user's question about the financial document.

<user_question>
{user_question}
</user_question>

<financial_document>
{financial_document}
</financial_document>
```

Here `{user_question}` is replaced by what the user asked and `{financial_document}` by the full extracted text. This method, often called prompt stuffing, needs little engineering, but it depends on the document fitting.

The second approach is Retrieval Augmented Generation (RAG), a technique for documents that are too big for a single prompt. RAG divides a document into smaller pieces called chunks. When a question needs answering, only the most relevant chunks go into the prompt, and the rest of the document stays out.

Choosing between the two means giving up one thing to gain another. RAG sacrifices simplicity in exchange for scalability and efficiency. A proper implementation takes more upfront work than filling in the template above, and in return an application can handle document collections that prompt stuffing could not handle at all.